**Q: Checking my understanding: in a plugin skill's instructions, "You must validate settings before use" counts as wrong style?**

Yes. The skill-development skill in Anthropic's plugin-dev plugin for Claude Code requires imperative/infinitive form, which means verb-first instructions instead of second person. It gives these lines as correct:

```
To create a hook, define the event type.
Configure the MCP server with authentication.
Validate settings before use.
```

It marks these second-person versions as incorrect:

```
You should create a hook by defining the event type.
You need to configure the MCP server.
You must validate settings before use.
```

Your sentence appears word for word in the incorrect list. The accepted form drops "You must" and starts with the verb: "Validate settings before use."